**How to lay out a Python commerce agent on `anthropics/commerce-agents`**

These steps follow the `/scaffold-commerce-agent` command of the commerce-builder Claude Code plugin.

1. In the project's virtualenv, install from the root of the reference repository. This brings in its seven packages and their pinned dependencies.

```bash
pip install -r requirements.txt
```

2. In the project's own `requirements.txt`, pin `commerce-common` and the role's `core` and runtime directories at the recorded ref, or vendor them. An editable path is never used.

```
git+https://github.com/anthropics/commerce-agents@<ref>#subdirectory=<PACKAGE_DIR>
```

3. Keep in the project, in a directory named as an importable module: a `StorefrontBackend` or `MerchantBackend` subclass, a `ShoppingAgentConfig` or `MerchantAgentConfig`, a copy of the role's `skills/`, its own `evals/` and `tests/`, and a shell. Import the prompt, tools, gates and executor from the packages.

4. Construct the agent. `skills=` can stand in for `skills_dir=`, and the memory store comes from `commerce-common/commerce_common/memory.py`.

```python
agent = ShoppingAgent(
    backend=backend,
    skills_dir=skills_dir,
    config=config,
    client=client,
    memory_store=memory_store,
)
```

`MerchantAgent` takes the same keywords.

5. Move flows that are not in the v1 index into `skills/_staged/`. They stay out of the index because `load_skills` in `commerce-common/commerce_common/skills.py` looks at direct children only. Running `/add-commerce-flow` later brings a parked flow back up.

6. Keep `## Commerce agent decision record` in `CLAUDE.md` current. It holds the approved plan along with `domain_search_notes` and `domain_rules`, with one subsection per agent if both exist, and it states the auth mechanism and the principal's source without any credential. `/add-commerce-flow` and `/author-commerce-evals` depend on it.